**Q: My contact just moved to another company. I assume the Common Room plugin's guidance counts that as purely a loss?**

No, it sees an opening as well as a caution. The Contact Signals Interpretation Guide, which supports the contact-research skill in the Common Room plugin, lists a recent job change to a new company among its job/professional signals. It treats the move as a warm intro opportunity at the contact's new company. The caution concerns the company your contact left, where the guide notes that the relationship may shift. It says "may," so the change at the old company is presented as a possibility and not a certainty.